**A coworker told me the Local Falcon plugin for Claude has 37 tools. That sounded high to me. Is it right, and what are they all for?**

Your coworker has the number right: the Local Falcon listing in the Claude marketplace states that the plugin offers 37 tools. The listing groups their purpose into five areas:

- AI visibility tracking
- geo-grid rank analysis
- competitor intelligence
- campaign management
- Google Business Profile monitoring

A geo-grid scan, the basis of the second area, checks a business's visibility from dozens of surrounding coordinates simultaneously. The Google Business Profile monitoring is handled by a Local Falcon feature called Falcon Guard, which watches profiles for unwanted changes.